**My traffic forecasts are guesses at this point. Can I leave some boxes empty on the Claude Platform on AWS limit request and send a follow-up later today?**

Fill in every field of the **Request higher limits** form before you click **Send request**. Guesses are acceptable, because rough estimates are fine for the numbers.

A same-day follow-up through the form won't work: your organization can send one request every 24 hours, and that allowance belongs to the whole organization. Put everything you want into the first submission.

Anthropic support reviews the request and sends its reply to the address in **Contact email**. That field takes one email address, so pick one that somebody will read.